**The harness-integrity gate and write access**

The harness-integrity gate in the `/claude-api hillclimb` eval scaffold notices when hashed harness files change, and detection is all it does. It sits on top of the session allowlist entry for the runner command and does not form a second security boundary. An agent already able to write anywhere the user can is beyond the gate's power to stop. That protection comes from keeping the allowlist scoped to the one runner command.